`attachments` on an `Example` (one test case in hillclimb state schema v2, claude-api skill) is an optional array of input artifacts. Each element is an `Attachment` object shaped `{ kind?, ref, alt? }`, in which only `ref` has no optional marker. The transcript view of `report.html` places these artifacts above the first user turn.

```json
{
  "attachments": [
    { "kind": "pdf", "ref": "inputs/brief.pdf", "alt": "Project brief" }
  ]
}
```